**Q: When I open an `/oss-review` memo from the claude-for-legal ip-legal plugin, which problems should I expect to see pulled up to the front instead of buried in the package list?**

A: Step 5 of Anthropic's `/oss-review` skill tells Claude to call out five failure modes in a top-of-memo section whenever they appear. They are dependencies whose license is unknown, license files that conflict with file headers, incompatible license combinations, non-OSI licenses posing as open source, and license changes. For a file-versus-header conflict, Claude is to read both and report it. For a license change, the concern is a package whose prior version was permissive and whose current version is source-available, which makes the pinned version matter.